Three of four sites at a climbing gym chain have the new certificate, and the fourth is scheduled for tomorrow. The developer of the membership tools asks whether the administrator can switch off the old signer tonight.

Not yet. Revoking a certificate authority (CA) on a Claude Enterprise MCP tunnel takes effect at once: requests fail immediately on any install that still uses that CA. They keep failing until an Owner adds the CA again or you replace it, so the fourth site would lose its tools overnight.

The developer finishes the last install and tests the tunnel with a tool call. When the test passes, an Owner (Owner or Primary Owner) opens the tunnel's page from **Organization settings > Tunnels** in claude.ai and, under **Certificates**, revokes the CA whose fingerprint matches the old one recorded at the start of the replacement.